**What happened overnight?**

Mei leads a small web team whose cleanup job ran at night. In the morning she wants to know exactly what was done to the code, and she would like to turn the good changes into something her team can review.

Her job is a Claude Code cloud scheduled task (research preview), and every run of it is a new full session. She opens the task's detail page and clicks last night's run in the **History** list. The run opens as a session where she can see what Claude did, review the changes and create a pull request.

Since each run gets its own session, Tuesday's work and Wednesday's work open separately. To compare them, Mei clicks each run in **History** in turn.